**Asking an MCP server about itself before using it**

Rafael is building a settings screen for a real-estate agency's desktop assistant. When an agent adds a server, he wants to show what it is, what it can do and whether the app can talk to it. So far he sends a throwaway request and inspects the failure.

Model Context Protocol (MCP) version `2026-07-28` provides `server/discover` for this. It is a remote procedure call (RPC) that returns the server's supported protocol versions, capabilities and identity in a single request. The RPC is mandatory in the protocol, though calling it is optional for clients.

Rafael's client can call `server/discover` when the server is added, display the identity and capabilities, and select a mutually supported version up front. Each later request still declares that version in the `io.modelcontextprotocol/protocolVersion` key of its `_meta` field.